**For Zoom Team Chat button clicks I should branch on the button's label text, shouldn't I?**

Branch on `actionItem.value` instead. For the `interactive_message_actions` webhook, sent when a user clicks a button in a chatbot message, the Team Chat webhook guide in the partner-built Zoom plugin for Claude names `actionItem.value` as the key field: it is the value you defined for the button. The example handler switches on it, sends a chatbot reply for `'approve'` and `'reject'`, logs unknown actions in the default case, and returns status 200:

```javascript
switch (actionItem.value) {
  case 'approve':
    await sendChatbotMessage(toJid, accountId, {
      body: [{ type: 'message', text: '✅ Approved!' }]
    });
    break;
  
  case 'reject':
    await sendChatbotMessage(toJid, accountId, {
      body: [{ type: 'message', text: '❌ Rejected' }]
    });
    break;
  
  default:
    console.log('Unknown action:', actionItem.value);
}

return res.status(200).json({ success: true });
```